**Is the translation layer needed?**

A museum's visitor chatbot receives questions in Spanish, Japanese and several other languages. The prototype translates each question into English with a separate service, sends it to Claude, and translates the reply back. That makes three calls per question, and the names of artworks sometimes get mangled on the way.

Multilingual support is a feature of Claude Platform: Claude works in many languages, with strong performance relative to English. The developer can try sending the visitor's question to Claude in its original language, with no translation service before or after. "Many languages" is not a promise about every language, so a sensible step is to run sample questions in each language that the museum's visitors use and compare the results with the old pipeline before removing it.